### Reading what Claude's code printed

*Beginner here. Claude's script has `print` statements. Do those come through as regular text blocks?*

They get a block of their own. Once you've answered all the programmatic tool calls (calls to your tools made by Claude's code, using the code execution tool at `code_execution_20260120` or later) and the code has finished, the Claude API returns a `code_execution_tool_result`. Nested in it is a `code_execution_result`:

```json
{
  "type": "code_execution_tool_result",
  "tool_use_id": "srvtoolu_xyz789",
  "content": {
    "type": "code_execution_result",
    "stdout": "Analysis complete. Top 5 customers identified from 847 total records.",
    "stderr": "",
    "return_code": 0,
    "content": []
  }
}
```

Printed lines are in `stdout`, next to `stderr` and `return_code`. If a response instead shows `stop_reason: "tool_use"` with a `caller` naming a code execution version, the code is paused and still needs results from you.